**The value `"ask"` of `evaluated_permission`**

`"ask"` in the `evaluated_permission` field marks a Claude Managed Agents tool call as paused until the client decides. It can appear on `agent.tool_use` events and on `agent.mcp_tool_use` events. Two permission policies produce it: `always_ask`, and `auto` in cases where no determination was made for the call. A Python event loop detects it this way:

```python
for event in stream:
    if (event.type == "agent.tool_use" or event.type == "agent.mcp_tool_use") \
            and event.evaluated_permission == "ask":
        ...  # answer with a user.tool_confirmation event
```